Which model identifiers can an application choose from? With Anthropic's official SDK for C#, two statements answer that question through the Models API. The first requests the list and receives one page. The second walks through all results, moving across pages, and writes out each identifier:

```csharp
var page = await client.Models.List();
await foreach (var m in page.Paginate()) { Console.WriteLine(m.ID); }
```

The listing method is `client.Models.List()`, the cross-page iterator is `page.Paginate()`, and the property that holds a model's identifier is spelled `ID`, with both letters in capitals.